**SessionStart and UserPromptSubmit compared: two ways to add context in Claude Code**

A hook in Claude Code is a custom command that runs automatically when a chosen event occurs. Two hook events turn a script's standard output (stdout) into context for Claude, and they differ mainly in timing.

| | SessionStart | UserPromptSubmit |
|---|---|---|
| Fires | When a session starts or an existing one resumes | When the user submits a prompt, before Claude processes it |
| Fate of stdout | Becomes conversation context automatically | Is added to Claude's context along with the prompt |
| Example command | `git status --short && echo '---' && cat TODO.md` | `cat ./current-sprint-context.md` |
| Context it typically supplies | Current git branch, recent commits, TODO list or sprint backlog, environment-specific configuration details | Sprint context, project priorities, recent error logs, test results |
| Other uses | Persisting variables through `CLAUDE_ENV_FILE` | Validating prompts, blocking certain requests based on content |

With the first example command, every session opens with Claude knowing the git status and the TODO list. With the second, the sprint context file reaches Claude on each prompt, so the user doesn't have to restate current priorities.

The exit code decides what happens to a script's output. Code 0 signals success, and stdout is then either processed for JSON or added to context. Code 2 is a blocking error: the action is prevented and standard error (stderr) supplies the error message. Any other code is a non-blocking error, with stderr shown in verbose mode.

Scripts can also read environment variables. `CLAUDE_PROJECT_DIR` holds the project root path, `CLAUDE_CODE_REMOTE` is true for web environments, and the standard variables from the user's shell are accessible. `CLAUDE_ENV_FILE` is provided for SessionStart hooks.